Sending an email, posting a message or changing a file outside the working folder are consequential steps, and a person who has handed a job to Claude is asked to approve them first. That person can also follow what Claude is doing in the sidebar, and can step in at any moment to interrupt the work and send it in another direction. Together these controls keep the user in charge of delegated tasks in Claude Cowork.